A reporting analyst at a publishing house builds a table of project activity from the Claude API and notices gaps. The editorial team's classic projects are in use every day, yet none of them appears in his results.

His script calls Get Project Usage, `GET /v1/organizations/analytics/projects`, a beta endpoint for organizations on a Claude Enterprise plan that needs an API key with the `read:analytics` scope. That endpoint covers only projects in the new projects experience. Classic projects are outside its scope and are reported by `/apps/chat/projects` instead.

The missing rows therefore come from the split between the two kinds of project. To report on both, he keeps Get Project Usage for the new projects experience and queries `/apps/chat/projects` for the editorial team's classic projects.